A build engineer serves plugins as downloadable archives from an artifact server. Most of them accept the same request header, but one plugin's download needs a different value for it. He is considering a second catalog just for that plugin.

Claude Code v2.1.238 or later offers a simpler route. A plugin entry in `marketplace.json`, the file that defines a marketplace, can carry a `headers` object: HTTP headers that Claude Code sends when it downloads that entry's archive.

```json
"headers": { "X-Repo-Key": "nightly-builds" }
```

The marketplace source, the object that says where Claude Code fetches the marketplace file itself, can have its own `headers`. When both set a header of the same name, the entry's header replaces the one from the marketplace source. He leaves the shared value where it is and overrides `X-Repo-Key` on that single entry.